**Glossary for the credential cleanup that follows a Claude Enterprise MCP tunnel correction**

The setup component of a Claude Enterprise MCP tunnel install stores the tunnel domain and ID at its first run and can't check the domain. Once a wrong value has been corrected and deployed, unused credentials are revoked. The terms below define that cleanup. On a research preview tunnel, the procedure applies only on release 3.0.0 or later.

**Owner.** A person with the Owner or Primary Owner role. Revoking a token or a certificate authority (CA) is an Owner's job, done on a tunnel's page in claude.ai. The page is opened from **Organization settings > Tunnels**.

**Correct tunnel.** The tunnel whose domain and ID the install should use. One revocation is required here in every correction: each setup token obtained for this tunnel is revoked under **Setup tokens**, unless it is revoked already. A Helm install also loses any `tunnel-setup` Secret at this point. This is step 1, and no circumstance skips it.

**Wrong tunnel.** A second tunnel that became involved. Any one of three links makes a tunnel count: the install or an added host used its ID or tokens, setup ran for it, or it lists the CA. With none of these links, steps 2 and 3 (comparing CA fingerprints and revoking on the wrong tunnel) are skipped.

**Revocable CA.** During this cleanup, a CA can be revoked only on the wrong tunnel, never on the correct one.

**Credential in use.** A token or CA that one of the wrong tunnel's installs still relies on. It stays in place, even though it sits on the wrong tunnel's page.